**When do I drop the tester-only check on my Claude sign-in button?** We hid it behind a cookie while our OAuth app was limited to test users, and it's still hidden.

**Answer:** Remove the check once the app is **Active** and **Who can link** reads **Any Claude user**, and before you request Anthropic's review of sign-up from your connector. At that point the button on your login page should be visible to everyone.

The reason is returning users. People who create an account through the **Continue with Claude** dialog box, which Claude shows when they add your connector, need that button to sign in again. Both the button and the dialog box are part of signing in with Claude, a beta service.